**How to install Anthropic Sandbox Runtime and choose its write paths**

Anthropic Sandbox Runtime (`srt`) restricts what a process can read, write and connect to. These steps keep a sandboxed command from using its write access to get code run outside the sandbox.

**1. Put the package outside every allowed write path.** One option is a global prefix that lies outside those paths:

```bash
npm install -g @anthropic-ai/sandbox-runtime
```

The other is `npx` run from outside the project. Avoid a copy in `<project>/node_modules/` when the project is writable: a sandboxed command can rewrite that copy, and the next `srt` started there runs the result unsandboxed. A copy compiled into an application is unaffected.

**2. Check for the placement warning.** `checkDependencies()` returns a warning for a copy placed like that, and the same warning is logged under `SRT_DEBUG`.

**3. Keep `allowWrite` narrow.** In `~/.srt-settings.json`, the `filesystem` block lists where writes are allowed and denied:

```json
{
  "filesystem": {
    "denyRead": [],
    "allowWrite": ["."],
    "denyWrite": ["~/sensitive-folder"]
  }
}
```

With `"."` allowed and the command run from the project directory, the project is writable, which is the condition that makes step 1 necessary.

**4. Review any wider entry.** Overly broad write permissions can enable privilege escalation attacks. Three kinds of location carry this risk:

- directories containing executables in `$PATH`
- system configuration directories
- user shell configuration files (`.bashrc`, `.zshrc`)

Writes to these can lead to code execution in a different security context when other users or system processes access the files.